**`tool_choice` of `auto` with parallel tool use**

On the Claude API, `tool_choice` defaults to `auto`. Combined with parallel tool use, which stays on unless `disable_parallel_tool_use` is set, `auto` lets Claude call any tool specified in the request, or more than one of them in a single assistant turn. This Anthropic Python SDK call writes the default out explicitly:

```python
from anthropic import Anthropic

client = Anthropic()

time_tool = {
    "name": "get_time",
    "description": "Gets the time in a given location",
    "input_schema": {
        "type": "object",
        "properties": {"location": {"type": "string"}},
        "required": ["location"],
    },
}

response = client.messages.create(
    model="claude-sonnet-5-5",
    messages=[{"role": "user", "content": "What's the time in San Francisco?"}],
    max_tokens=1000,
    tool_choice={"type": "auto"},
    tools=[time_tool],
)
```